At an airline caterer, the internal menu-planning tool reaches Claude through the company's cloud account instead of calling Anthropic directly. The developer who owns it wants to switch to Claude Opus 5.6 and is unsure whether its prompts can go unretained there.

Claude Opus 5.6 is a Covered Model, so it requires 30-day data retention unless the organization qualifies for zero data retention, and that requirement applies wherever Covered Models are offered. An organization that uses Claude through a cloud provider should ask its account team whether it can use Claude Opus 5.6 on that provider with zero data retention. Unless Anthropic has confirmed eligibility, the tool uses the model with 30-day retention. If the provider is Amazon Bedrock, AWS can also confirm eligibility. This path assumes the caterer doesn't run a platform offering Claude to its own customers, because that case takes precedence.